A game developer working in Godot, Unity or Unreal Engine may want a level built on a place that exists, such as an actual canyon, island or mountain. One entry on the Claude marketplace addresses this need: give the name of the location and receive its landscape for the engine. That plugin is called 3D Terrain Design for Games.